A bookkeeper's assistant, built by a freelance developer on the Claude API, reconciles a month of transactions through a tool that returns ten rows per call. On busy accounts Claude keeps asking for the next batch, and each request adds another pause.

Returning bigger pages from the tool addresses this. If each lookup returns more rows, for example twenty instead of ten, tasks that page through long results need fewer lookups, and every lookup avoided is one less round trip to the model. The change lives in the developer's own tool: its page size.

In the Claude Cookbook's November 2026 latency eval on Opus 5.5 at medium effort, doubling the estimate lines or ledger rows per lookup cut median (p50) latency by 10%. Bigger pages are recommended where tasks page through long results; they add input tokens in exchange for fewer calls.